An older proxy sits between a library-catalog agent and Anthropic, and it answers `422` to request fields that it doesn't recognize. The developer wonders whether this will break the agent, which runs on a self-hosted Claude Managed Agents server with the `anthropic` provider and the proxy named in `ANTHROPIC_BASE_URL`.

The relevant setting is `inference.model_fallback` (`CMA_INFERENCE__MODEL_FALLBACK`), which applies only to `anthropic` and defaults to `true`. While it is on, model calls ask for server-side fallback by carrying a `fallbacks` field and the header `anthropic-beta: server-side-fallback-2026-07-01`. A proxy might reject either one. When the rejection is a `400` or a `422`, the server sends the call again without them. To stop asking for server-side fallback altogether, set:

```yaml
inference:
  model_fallback: false
```